**"Session not found" in the Anthropic Console**

The "Session not found" page appears when a trace link for a Claude Managed Agents session has `default` in its workspace position, as in `https://platform.claude.com/workspaces/default/agents/sessions/{session_id}`, but the session lives in a different workspace. The Console does not redirect to the right workspace automatically. The page has a **Search workspaces** button, and clicking it locates the session. Putting the real workspace ID in the link avoids the error page.